A session in Claude Managed Agents (beta) is a long-running interaction with an agent, and it is a stateful resource. Its transcript persists until the developer deletes it. This persistence is part of the data-handling terms for Managed Agents, under which the product is not eligible for zero data retention (ZDR), except for self-hosted Managed Agents under Legacy ZDR. Those terms apply to `/v1/sessions` along with `/v1/agents` and `/v1/environments`.